**Q: Our MCP client sends `notifications/initialized` over HTTP. Notifications don't get a reply, so I assumed only real requests need the method header. Right?**

That assumption is wrong under SEP-2243, the Model Context Protocol proposal titled HTTP Header Standardization for Streamable HTTP Transport (created 2026-02-04, status Final). It requires `Mcp-Method`, a header that copies the JSON-RPC `method` field, on notifications as well as requests sent by POST over Streamable HTTP:

```http
POST /mcp HTTP/1.1
Content-Type: application/json
Mcp-Session-Id: 1f3a4b5c-6d7e-8f9a-0b1c-2d3e4f5a6b7c
Mcp-Method: notifications/initialized

{
  "jsonrpc": "2.0",
  "method": "notifications/initialized"
}
```

The header is required for compliance with the MCP version that introduces it. SEP-2243 records the design as it was accepted, so check the current MCP specification for later changes.